**Q: I lead change management, and I worry our teams will drift back to old habits once agents are in place. What does Deloitte recommend?**

Deloitte addressed this in Anthropic's 2026 State of AI Agents report, saying that for enterprise AI programs to succeed, employees need to adopt new processes without regressing to old behaviors. It called for clear communication about how working with agents improves outcomes and enhances the workplace experience. Training people on new tools is not enough in its view: organizations need to upskill their workforce and incentivize participation in transformed ways of working. Deloitte said agent deployment and human behavior change need to happen in tandem. As organizations begin to unify their IT estate, they will also need to unify their workforce behind the transformation, "generating buy-in and enthusiasm rather than skepticism and reluctance."